Someone studying for the bar over the summer wonders how long she can go before seeing a rule again once she has recalled it correctly. The flashcards skill (`/law-student:flashcards`) in the law-student plugin of Anthropic's claude-for-legal repository uses simple Leitner-style buckets, stages that a card moves through as it is learned, rather than a full spaced repetition system. There are four, in this order: new → learning → review → mastered.

When she marks a card `right` after seeing the answer, it moves up one bucket. The next review is set by bucket: +1 day for new, +3 days for learning, +7 days for review and +21 days for mastered. The gaps widen from one day to three weeks as a card climbs.